`agentforce-architecture-analyze` is a skill in the Agentforce ADLC plugin, found in the Claude marketplace. It takes a declared architecture snapshot of one Agentforce agent. The snapshot covers the agent's planner, topics, actions, flows, Apex, prompt templates and NGA plugins. From this, the skill renders an architecture document that a person can read, together with Mermaid output.